Engineering lead Rafael often watches problems stall because everyone has a piece of the answer and nobody has an hour to spare. He wants to know whether a Slack assistant would notice.

Anthropic's example for its August 13, 2026 update to Claude Tag, which adds Claude to Slack channels, shows this case. Two engineers chase the same bug: Priya has a theory, Devon has the evidence, and neither message asks for anything. The old classifier read each message alone and correctly did nothing, twice. After the update, Claude reads the messages together, opens a thread with the investigation already running and pulls both engineers in, with no @-mention.

Rafael keeps control over how far that goes, because Claude acts within the boundaries of the permissions, tools and scope that have been configured.